Three odd things happen to a graduate student in one week of using an AI assistant for his literature review. A cited paper turns up in no library search, a percentage has no traceable origin, and a real scientist is credited with an event that never involved her.

All three are forms of hallucination, the term Anthropic uses for an AI model making something up. A hallucinating AI might cite a research paper that doesn't exist, make up fake statistics, or get facts wrong about real people or real events. Anthropic has shown an example with Claude itself: asked about papers written by Jared Kaplan, Claude confidently gave titles, and none of them existed. When the student works with Claude, he should look up each citation, trace each number and verify claims about real people before relying on them.